On a Team or Enterprise plan, an Owner must take a step before people can use Anthropic's new connectors for editing Google files from a Claude chat: the Owner has to enable them. The features in question are the Google Docs, Sheets, and Slides connectors. They were in beta when Anthropic announced them on October 6, 2026, together with the Claude for Google Workspace add-on.